Marta has just taken over as platform administrator at a logistics company. Her predecessor set up several places where the organization's trace data gets sent, but the only record is an old spreadsheet she doesn't trust. She wants the real inventory, with recent additions at the top.

The Claude API answers this with List Telemetry Destinations, reached at `GET /v1/organizations/telemetry_destinations`. It returns the organization's telemetry destinations sorted newest first, so the most recently created entries appear at the start of the `data` array.

```bash
curl https://api.anthropic.com/v1/organizations/telemetry_destinations \
    -H 'anthropic-version: 2026-10-21' \
    -H "Authorization: Bearer $ANTHROPIC_API_KEY"
```

Called this way, the endpoint lists destinations across the organization. If Marta later cares only about particular workspaces, the optional `workspace_ids[]` query parameter narrows the list to destinations that cover at least one of them.